Grant writer Owen skimmed the first page of his arts nonprofit's new rules on AI, saw several prohibitions in a row, and concluded that AI was off limits. He went back to researching funders by hand, although the rules allowed AI help with exactly that work further down.

Order shapes how staff read a nonprofit's AI usage policy. When approved use cases, the tasks staff may do with AI tools, come before the restrictions, the policy is framed as enabling responsible use instead of merely limiting behavior. Claude Academy's "Generate an AI policy" use case gives donor communications, grant research and administrative tasks as examples to lead with. Owen's director, who drafted the policy with Claude, can ask Claude to reorder the sections so that permitted uses appear first and restrictions come after them.